**Q: We call Claude through Amazon Bedrock with the Anthropic Python SDK. A colleague told me that the Bedrock client can't count tokens. Still true?**

That information is out of date. Version 2.22.0 of the Anthropic Python SDK, released on 2026-12-16, added support for token counting on the Bedrock client, so upgrading to that version gets you the feature.

The same release included a second Bedrock change: it added IAM user and root user caller types for Amazon Bedrock. If your code handles caller types for Amazon Bedrock, those two are the ones that arrived in 2.22.0.